# Review of a rollout plan for Claude's Legal plugin

A legal operations lead drafted this plan for Anthropic's pre-built Legal plugin, a package of skills and connectors for legal work in Claude.

> 1. Customize the plugin by connecting our document store.
> 2. Close the session when Claude finishes.
> 3. Copy the plugin from my laptop's storage to colleagues.
> 4. Ask the admin to assign it to the legal group only.

**Step 1 is incomplete.** The document store is the right connection, but two inputs are missing. Share the standard positions by clause type, stating what is acceptable, what is negotiated, and what is escalated. Reference past redlines and the fallback clause library too. With all three inputs, `/review-contract` flags deviations against your positions using your severity labels, and `/triage-nda` screens against your defaults for term, jurisdiction, and carveouts.

**Step 2 skips the review and the save.** Claude ends the session with a summary of changes and a file card for the plugin. Click through the files to read the rewritten instructions, then click **Save plugin** to add it to your account.

**Step 3 assumes the wrong location.** Plugins added in Claude on the web or in Claude Desktop are saved to the account and not to the computer. What you pass around is the packaged `.plugin` file from the session. Colleagues install it on the plugins page with `Add` › `Upload plugin`.

**Step 4 depends on the plan.** An admin can add the plugin for the organization. Giving it to one group, so that the whole department shares one pre-configured version, is available on Enterprise plans.